Forty pull requests are waiting for Gabriel, a staff engineer at an online marketplace. Team policy says a person must read every line, and a button-color tweak sits in the same queue as a rewrite of the checkout logic.

The policy reflects the traditional Deploy stage of the software development lifecycle (SDLC), in which humans review every line of code. Claude Academy's AI-native SDLC playbook describes a different arrangement for Deploy: code passes through layers of agentic review, meaning review carried out by AI agents, and human review is reserved for regulated and critical code. Applied to Gabriel's queue, the cosmetic change would go through the agent layers, while the checkout rewrite, which his team treats as critical, would still get a human reviewer. The playbook also states that humans remain accountable for every decision that requires judgment.